**Where to cache when a request ends in a one-turn reminder**

When a Claude API request ends with a reminder meant for one turn, the explicit cache breakpoint belongs on the final block of the preceding user turn, often a `tool_result`. A cache key never includes a reminder that has been cleared by a later user message, so a breakpoint on the reminder would have nothing to match. For that reason the API disallows `cache_control` on turn-scoped system messages, the beta feature set with `clear_at: "next_user_message"`. Requests that use top-level automatic caching need no special handling, since it passes over these messages when selecting a breakpoint.